**Replacing a key that sees every subsidiary**

A hotel group has a parent organization with a separate Claude organization for each brand. Its internal reporting tool reads from all of them using one older secret. When a developer creates a replacement in claude.ai, it covers her own organization alone.

A key created in claude.ai is for that organization only. To replace an Admin API key (a key that manages and reports on organizations) that also reads other organizations, use Centralized Management. The parent organization must be enrolled in it and include a Claude Enterprise organization; otherwise, create a key in each organization.

Cross-organization keys are created and deleted at https://admin.claude.com/api-keys, under **Identity and access**. Compliance API scopes require a parent organization owner, and a key with group scopes only can come from a parent organization owner or admin. Existing keys that work across all organizations keep that access.